**Retrying Create Bundle Domain (Claude Tag)**

Create Bundle Domain, the beta Claude API endpoint that adds an allow or block entry (a Bundle Domain) to a Claude Tag Bundle, can be sent again after a timeout or a 5xx error. If the Bundle Domain was already stored by the earlier attempt, the repeated request returns status 409.

```
POST /v1/organizations/claude_tag/bundles/{bundle_id}/domains
```